Message counts on a brewery's internal report look suspiciously low for its biggest Claude Code sessions. The developer's script fetches a page of the transcript, sees 63 messages where it asked for 100, and concludes that the conversation is over.

That stopping rule is wrong for the Compliance API's local session messages endpoint, which Claude Enterprise organizations use to read sessions run on users' machines. A page can end early when the response reaches its size limit, so a short page says nothing about completeness. Only `next_page` being `null` marks the end. Until then, pass the value back as `page`. The `limit` parameter defaults to 100 and goes up to 1,000, but the same rule holds at any value.

```bash
curl --fail-with-body -sS -G \
  "https://api.anthropic.com/v1/compliance/apps/sessions/local/$SESSION_ID/messages" \
  --data-urlencode "limit=1000" \
  --data-urlencode "page=$NEXT_PAGE" \
  -H "x-api-key: $ANTHROPIC_COMPLIANCE_ACCESS_KEY" \
  -H "anthropic-version: 2026-10-21"
```